**The three tabs of the Claude Projects page**

The Projects page at claude.ai/projects has three tabs: "Your projects," "Organization," and "Shared with you." The "Your projects" tab lists the projects you created. The "Organization" tab lists projects that other members have shared with your organization. Because projects are spread across these tabs, check all three whenever you can't find the one you want.